**Porting notes: reusing a Claude Opus 5.5 cost script for a different model (Python)**

A script that prices Claude API requests has a fixed formula and three model-specific prices. For `claude-opus-5-5` at list prices, in dollars per million tokens:

```python
INPUT_PER_MTOK = 4.00
CACHE_READ_PER_MTOK = 0.20
OUTPUT_PER_MTOK = 20.00

usage = response.usage
cache_writes = usage.cache_creation
writes_1h = cache_writes.ephemeral_1h_input_tokens if cache_writes else 0
writes_5m = cache_writes.ephemeral_5m_input_tokens if cache_writes else 0
cost = (
    usage.input_tokens * INPUT_PER_MTOK
    + writes_1h * INPUT_PER_MTOK * 2.0
    + writes_5m * INPUT_PER_MTOK * 1.25
    + (usage.cache_read_input_tokens or 0) * CACHE_READ_PER_MTOK
    + usage.output_tokens * OUTPUT_PER_MTOK
) / 1_000_000
```

**What you replace.** Swap all three prices for the new model's. Look up the cache-read price on its own rather than deriving it. Claude Opus 5.5 charges 0.05x its input price for reading from the prompt cache, which is how $4.00 becomes $0.20, but the multiplier is different on other models, so `INPUT_PER_MTOK * 0.05` is not a portable shortcut.

**What stays.** The formula keeps five terms, one per token count: uncached input, 1-hour cache writes, 5-minute cache writes, cache reads, and output. A task usually spans several requests, so its cost is this figure summed over every request in it. The Usage and Cost Analytics API reports the aggregate.

**Where fixed prices stop working.** Two cases need a rate chosen request by request:

- On Claude Haiku 5.5, the rates depend on each request's prompt length, and that length includes cache reads and cache writes, not just `input_tokens`.
- A response whose `usage.speed` is `"fast"` ran in fast mode and must be priced at the fast mode rates instead of the standard ones.